**Q: Every time Claude sends an Outlook email for me, I have to approve it, and I can't pick Always allow. Is something broken? We're on Enterprise and have had the connector for ages.**

Nothing is broken. Team and Enterprise organizations that added Claude's Microsoft 365 connector before November 9, 2026 have a default limit on 11 write tools. These tools send email or Teams messages, create, change, delete, or respond to calendar events, or set automatic replies. While the limit applies, users can't choose Always allow for them, so in chat and Cowork you confirm each use.

Anthropic will remove the limit on or after December 9, 2026. Organizations that have enabled HIPAA aren't part of this change.